**A missing include with no warning in the check run**

Rules from an included file can be absent from a pull request review while the check run mentions no skipped include. In Claude Code's Code Review, one cause is a naming mismatch in the root `REVIEW.md`: `@Review-Security.md` doesn't match a file named `review-security.md`, because case counts. An unmatched line is left as ordinary text and goes unreported. Compare the `@` line with the file at the repository root character by character, and rename any file whose name has a space in it.